Access Transparency, under Enterprise Frontier Safeguards (EFS) or Enterprise Data Controls (in beta on Claude Platform), starts without a request from you on Claude Platform and on Claude Models on Google Cloud (Anthropic managed). Any one of three actions on a workspace is enough: turning off Anthropic Human Review, attaching a customer-managed key, or turning on EFS. From then on you get a record when someone at Anthropic views covered data. The activation affects that single workspace, and you can't turn Access Transparency off.